Finding a Zoom meeting and then doing something with it, such as pulling its summary or writing a Zoom Doc from it, takes a sequence of tool calls. In Anthropic's knowledge-work-plugins repository, the partner-built Zoom plugin for Claude lays out those sequences against the tools that Zoom's MCP (Model Context Protocol) surface currently offers. They appear in the plugin's zoom-mcp skill, in the examples guide called "Search and Act", which describes itself as "Patterns for finding meetings and taking action using the current Zoom MCP tool surface."